An engineer building a helper for reading floor plans lets Claude describe the area it wants enlarged in words like "upper left, near the stairs", then guesses at the rectangle. He wants exact numbers instead.

The Claude Cookbook's Python zoom tool recipe defines `ZOOM_TOOL`, a `ToolParam` named `"zoom"` for the Claude API. Its `input_schema` requires four integers, all in pixels, with the origin at the image's top-left corner: `x1` is the left edge, `y1` the top edge, `x2` the right edge (must be greater than `x1`) and `y2` the bottom edge (must be greater than `y1`).

```python
from anthropic.types import ToolParam

ZOOM_TOOL: ToolParam = {
    "name": "zoom",
    "description": (
        "Zoom into a rectangular region of an image. Returns the region cropped "
        "from the full-resolution original and magnified, so that small details "
        "become legible."
    ),
    "input_schema": {
        "type": "object",
        "properties": {
            "x1": {"type": "integer", "description": "Left edge of the region, in pixels (the origin is the image's top-left corner)"},
            "y1": {"type": "integer", "description": "Top edge of the region, in pixels"},
            "x2": {"type": "integer", "description": "Right edge of the region, in pixels (must be greater than x1)"},
            "y2": {"type": "integer", "description": "Bottom edge of the region, in pixels (must be greater than y1)"},
            "image_index": {"type": "integer", "description": "Which image to zoom into, counting images in the conversation from 0. Omit when there is only one image."},
        },
        "required": ["x1", "y1", "x2", "y2"],
    },
}
```

`image_index` is optional.